Zapier for Customer Support, a plugin in the Claude marketplace, lists three core ticket tasks. It finds tickets in a help desk such as Zendesk, Freshdesk, Help Scout, Intercom or Front, it reads each ticket's history, and it drafts replies. The listing describes those replies as drafts "for agent approval," so a support agent approves them.